**Q: Server-side fallback: which settings does the second try use?**

That is decided by the rules of the `fallbacks` field, so look it up instead of guessing. On the Claude API, server-side fallback lets another model take over a refused request, and such a request is made up of attempts. Anthropic's reference page "Server-side fallback requests" sets out three things: the rules for the `fallbacks` field itself, the way the settings of each attempt resolve, and the way the field works with other features. For your question, read the part on how per-attempt settings resolve. If the same request also relies on other Claude API features, check the part on feature interactions before you ship.